A ferry operator keeps the previous release's Compose directory as a fallback for the server that runs its timetable agents. Since that copy was made, the key that signs the agents' tokens has been replaced. Tonight the team plans to return to the older release.

Rolling back an upgrade of self-hosted Claude Managed Agents starts the old release from its old Compose directory or values files. Those can still hold or name an earlier agent identity key, including one that was retired after a leak.

So the team inspects the fallback before starting it. If it holds or names an earlier key, they first replace that with the key now in use and its files. In that case they also bring `published_key_files` into line with the settings in use, because the old list can put a leaked key back into the published key set.